How often each tool ran, and how long each run took, are both captured in the Claude Cookbook tool evaluation notebook of September 10, 2025 (`anthropic` Python SDK, `claude-sonnet-4-6`). The agent loop reads `time.time()` before and after every tool call and keeps, per tool name, a `"count"` and a list of `"durations"`. When the loop finishes it returns two values, the first text block's text from the final response and those measurements:

```python
response = next(
    (block.text for block in response.content if hasattr(block, "text")),
    None,
)
return response, tool_metrics
```

The measurements are held in `tool_metrics`.